**Can the tool set change while the Claude SDK tool runner is mid-loop?**

Yes, provided the model supports mid-conversation system messages and tool changes. The tool runner, the beta SDK feature that executes Claude's tool calls automatically, has one helper for adding tools and one for removing them. Their names vary by language:

| SDK | Add | Remove |
|---|---|---|
| Default spelling (Python, Ruby) | `add_tools()` | `remove_tools()` |
| TypeScript, PHP | `addTools()` | `removeTools()` |
| Java | `addTool()` | `removeTool()` |
| C#, Go | `AddTools()` | `RemoveTools()` |

Both helpers have a prerequisite: create the runner with the `inline-tools-2026-09-15` beta, and run it on a platform that accepts that beta. Note that Java's method names are singular.